A solo developer runs a booking site for yoga studios. Pages are sometimes slow, and his application reports nothing about where the time goes. He has opened a Honeycomb account, which is still empty.

What he lacks is instrumentation in his application that sends data to Honeycomb. The Honeycomb plugin in the Claude plugin marketplace handles this through its `otel-instrumentation` skill, which covers three things: OpenTelemetry SDK setup, custom instrumentation and sending data to Honeycomb.

Its trigger phrases match the stages he will go through. At the start he might ask Claude to "instrument my app", "add tracing", "set up OpenTelemetry" or "configure OTel". Later, when he wants detail on the booking step in particular, the listed phrase "add custom spans" points to the same skill.